`claude mcp add --web` is a Claude Code command that adds a remote MCP server to the user's claude.ai account as a connector. It is run with two pieces of information: a name and the server's https:// address. The claude.com changelog described the command on Dec 3, 2026, as available on paid plans.

```
claude mcp add --web
```

The name and the https:// address are supplied along with this command.